**There are unfamiliar fields in a Claude Tag token I decoded. Should my verifier reject the token, or could I use them in a policy?**

Do neither: ignore them. Claude Tag identity tokens may carry extra claims that Anthropic uses internally for audit, and Anthropic may add claims later. The documented claims are `iss`, `sub`, `aud`, `iat`, `nbf`, `exp`, `jti`, `tenant`, `agent_id`, `profile_id`, `platform`, `slack_workspace_id` and `slack_channel_id`.

A verifier must ignore any claim outside that list, never base an authorization decision on it, and never depend on it being present. Authorize on `sub`, which names the agent and your organization, or on `tenant` and `agent_id` if your verifier is a gateway or authorization server.